"Can I just click Next through all of this?" asks a developer setting up a podcast show-notes generator on Azure App Service. She created a fresh Microsoft Entra app registration with `requestedAccessTokenVersion` set to `2`, and she now has the Claude Console's **Connect workload** wizard open on the **Microsoft Entra** tile to set up Workload Identity Federation.

One default needs changing. The **Token issuer** selector starts on v1, a choice meant for tenants whose existing registrations emit v1.0 tokens. Her registration emits v2.0 tokens, so she must select **v2.0 (login.microsoftonline.com)**. The reason is that the registered `issuer_url` has to equal the token's `iss` claim exactly, and a v2.0 token carries `https://login.microsoftonline.com/<TENANT_ID>/v2.0`. Decoding a sample token and reading its `ver` claim confirms which version she has.